`irm https://claude.ai/install.ps1 | iex` is the command that installs Claude Code on Windows, and it is run in PowerShell:

```powershell
irm https://claude.ai/install.ps1 | iex
```

In a Claude Enterprise rollout, admins share it with end users as the first step of connecting Claude Code to an enterprise account. The command is specific to Windows PowerShell. Users on macOS, Linux or WSL run `curl -fsSL https://claude.ai/install.sh | bash` instead. Once the install finishes, typing `claude` in the terminal starts Claude Code.